"Why can't anyone find our bakery's site on Google?" Tom's business partner asks him this most weeks, and Tom wonders whether a question put so plainly is something a plugin for Claude is built to handle.

It matches the stated purpose of website-seo-audit, one of the items included in the Website SEO Audit plugin that Pagespool lists in the Claude marketplace. The item produces an SEO audit of a website, meaning a review of its search engine optimization, along with new titles and meta descriptions to paste in. A meta description is a short summary of a web page. The item's description says to use it when somebody asks what is wrong with their site's SEO, why the site doesn't show up or rank on Google, or how to improve it. The partner's question is the second of those cases.